The portfolio-rebalance-review skill in Claude for Financial Advisors describes its current-against-proposed performance comparison as "history, not prediction" and tells Claude to say that plainly. How the proposed allocation would have behaved over a period that has already happened is not a claim about how it will behave. The results are folded into the Before / After section of the drift analysis, and the same caveat carries into the Step 5 rebalance rationale memo wherever the memo cites the figures.